A pause in chat or Claude Cowork where Claude waits for you to choose "Allow once" or to decline is what a connector tool set to "Always ask" produces. Read the request carefully before approving. In Auto mode, Claude normally keeps working while an automated check screens actions for safety, but for this tool your decision stands in for that check. The "Always ask" setting is arriving gradually on Pro, Max, Ultra, Team and Enterprise plans, and Dispatch and research don't fully support it yet.